Haloo ranks the results of a trademark clearance search by likelihood of confusion, according to the Haloo Trademark Clearance listing in the Claude marketplace. The listing adds that each result comes with a legal rationale. A user who runs a Haloo search in Claude therefore receives, by Haloo's account, an ordered set of conflicts with legal reasoning attached to every entry.